**Length, scope and subagents on Claude Opus 5**

*Our report-writing agent spawns subagents and double-checks its work. Is any of that addressed for Claude Opus 5 specifically?*

It is. "Prompting Claude Opus 5" describes how prompting this model differs from prior Opus models, and its topics line up with your agent. On output size, it covers response length and verbosity along with written deliverable length. On how the work is carried out, it covers task scope and over-verification, subagent control, and self-correction. User-facing progress updates complete the list of six areas. Review the agent's prompts against this guide before you turn to the general techniques for current Claude models.